**My CI step calls marketplace validation and passes whenever the request succeeds. It passed on a repository that doesn't even exist. Bug?**

That is the intended behavior, and your check needs to read the response body. In the Claude Enterprise Plugins API, `validate_repository` and `validate_archive` both return the same `plugin_marketplace_validation_report`, and problems with the content appear in that report instead of as HTTP errors. The request succeeds with `valid: false` even when the repository or archive cannot be read at all.

Gate the step on `valid`, as in this Python SDK example:

```python
client = anthropic.Anthropic()

report = client.organization.plugin_marketplaces.validate_repository(
    repository_url="https://github.com/example-org/claude-plugins",
)
if not report.valid:
    raise SystemExit("marketplace validation failed")
```